Automatic activation of the `claude-api` Agent Skill has three triggers:

- Code imports an Anthropic SDK: `anthropic` in Python or `@anthropic-ai/sdk` in TypeScript/JavaScript.
- The developer asks Claude to build, debug or optimize something with the Claude API, an Anthropic SDK or Claude Managed Agents (beta).
- A model reference or a Claude feature is added, modified or tuned in a file. The features are prompt caching, adaptive thinking, compaction, tool use, batch, files, citations and memory.

The skill stays inactive for general programming tasks, ML/data-science work and code that imports other AI SDKs such as OpenAI.